A teaching assistant hands out a Jupyter notebook to forty students, each with a different Python environment. He wants the notebook to stop early with a clear message when someone's Claude Agent SDK is too old to launch dynamic workflows, the Claude Code feature where a script orchestrates many subagents.

Dynamic workflows need Claude Code v2.1.154 or later, which `claude-agent-sdk` 0.2.90 and later bundle. A version assertion near the top of the notebook catches older installs:

```python
import re
import claude_agent_sdk

version_match = re.match(r"(\d+)\.(\d+)\.(\d+)", claude_agent_sdk.__version__)
sdk_version = tuple(int(g) for g in version_match.groups()) if version_match else (0, 0, 0)
assert sdk_version >= (0, 2, 90), (
    f"claude-agent-sdk {claude_agent_sdk.__version__} is too old for dynamic workflows - "
    "re-run the install cell, then restart the kernel"
)
```

A student who hits the assertion re-runs `%pip install -U "claude-agent-sdk>=0.2.90"` and then restarts the kernel, because a kernel that already imported the older version needs a restart to pick up the new one.